The `<a:prstDash val="dash"/>` element turns a solid PowerPoint line into a dashed one. In the PowerPoint XML reference of the pitch-deck skill, part of the Pitch Agent plugin in the anthropics/financial-services repository, it sits inside the `<a:ln>` line element, after `<a:solidFill>`, on a shape whose geometry is `<a:prstGeom prst="line">`.

```xml
<a:prstGeom prst="line">
  <a:avLst/>
</a:prstGeom>
<a:ln w="12700">
  <a:solidFill>
    <a:srgbClr val="E67E22"/>
  </a:solidFill>
  <a:prstDash val="dash"/>
</a:ln>
```

The reference offers this pattern for targeted modifications of elements that already exist. Shapes should first be created with the python-pptx library, because creating them in raw XML risks shape ID collisions. The color `E67E22` is a placeholder.